Copying option names from a Python prototype into Ruby, the developer of a plant-nursery newsletter tool gets the secret key's name wrong. The tool hands an AWS access key and secret key directly to the beta client for Claude Platform on AWS, which then signs requests with SigV4.

Ruby keeps `aws_access_key` but calls the secret `aws_secret_access_key`. The pair is named differently across the SDKs:

| SDK | Access key | Secret key |
| --- | --- | --- |
| Python | `aws_access_key` | `aws_secret_key` |
| Ruby | `aws_access_key` | `aws_secret_access_key` |
| TypeScript, PHP | `awsAccessKey` | `awsSecretAccessKey` |
| Go | `AWSAccessKey` | `AWSSecretAccessKey` |
| Java | `.awsAccessKey()` | `.awsSecretAccessKey()` |
| C# | `AwsClientOptions.AwsAccessKey` | `AwsClientOptions.AwsSecretAccessKey` |

Rust takes another form: `Auth::provider()` together with `aws_credential_types::Credentials`. An `api_key` passed at creation takes priority over the key pair.